**Telling MCP tunnel chart versions apart by address**

The address of the Helm chart for a Claude Enterprise MCP tunnel reveals its version: `mcp-tunnel` means chart 2 regardless of the install's name, and `tunnel` means chart 3. Using chart 3 on a release that runs chart 2 leaves two options. Upgrade from research preview with a new `values.yaml`, or go back to the chart 2 address and omit `tunnel.connectTokenSecret` from your values. The error for this mismatch is `this release runs chart 2.x, and this is chart 3.x`.